**What does hooking Claude up to Microsoft 365 actually let my staff do? Is it only for reading email?**

It covers more than mail. The Microsoft 365 connector in the Claude apps lets people in your organization ask Claude about content in four services: Outlook, SharePoint, OneDrive, and Teams. Reading isn't the ceiling either. The connector includes write tools, which are tools that change content rather than just retrieve it. When those write tools are turned on, Claude can also send mail or update files on a person's behalf. So if someone wants Claude to answer questions about a Teams discussion or a OneDrive document, the connector handles that, and with write tools on it can go further and edit a file or send a message for them.